**As the incident lead, I want to be sure about this: Claude can suggest we raise the severity, but a person still makes it official?**

That's correct. Under the `incident-investigate` skill in Anthropic's claude-tag-oncall plugin, Claude may recommend a severity level or recommend changing one, while declaring it belongs to a human. Which human depends on the team: it is whoever the oncall memory says does that. The oncall memory is the shared set of notes that channels across the workspace reuse, and the `oncall-init` setup skill records in each team's section who declares an incident. Claude offers its recommendation as a guess in the org's own terms, and the named person decides.